**Anthropic's fixes for generic and off-topic responses**

Anthropic's guide "Best practices for prompt engineering for 2026" (November 10, 2025) includes a troubleshooting list for prompts that produce unexpected results. For a response that is too generic, it recommends adding specificity, examples or explicit requests for comprehensive output, such as asking the AI to "go beyond the basics." For a response that is off-topic or misses the point, it recommends being more explicit about the actual goal and providing context about why you are asking.